**I went to the Claude Models overview looking for structured outputs and tools. Wrong place? Aren't the two overview pages basically the same thing?**

They do different jobs, and the one you want is the Features overview.

- **Features overview:** lets you browse all Claude capabilities on Claude Platform, including tools, context management, structured outputs and more.
- **Models overview:** lets you compare Claude models by capability and cost.

Think about which question you are asking. "What capabilities does Claude offer for my app?" belongs to the Features overview. "Which Claude model should I put in my request, given what it can do and what it costs?" belongs to the Models overview. Since tools and structured outputs are capabilities, start with Features, then turn to Models when it is time to choose between models.